An `anthropic-workspace-id` header must not appear on traffic to Claude Models on Google Cloud (Anthropic managed), where the workspace ID is part of the URL. The `ant` CLI adds that header anyway when `ANTHROPIC_WORKSPACE_ID` or `--workspace-id` has a value, so leave both unset. To choose a workspace correctly, export `ANTHROPIC_GOOGLE_CLOUD_WORKSPACE_ID` or pass the `--google-cloud-workspace-id` flag.